**Does the choice of Claude model limit direct prompting access?**

All Claude models can be prompted directly through the same API, so the choice of model does not remove access. Model choice does matter for one data handling question. Zero data retention is listed as eligible, but Covered Models are subject to restrictions. HIPAA readiness is listed as eligible too. The interface with this coverage and these eligibility statuses is the Claude Messages API.